**Briefing: what sandboxed commands can read in a Windows user profile under srt**

The profile grant of Anthropic Sandbox Runtime (srt) on Windows (alpha) is an on-disk permission that gives the sandbox group read and execute access, never write, to selected parts of the user's profile. Paths are under `%USERPROFILE%` unless marked.

**Installed tools.** The grant covers `%LOCALAPPDATA%\Programs`, `%LOCALAPPDATA%\Microsoft\WinGet` and `%APPDATA%\npm`. It covers the Node version managers in `%APPDATA%\nvm`, `%APPDATA%\fnm`, `%LOCALAPPDATA%\fnm_multishells` and `%LOCALAPPDATA%\Volta`, plus `%LOCALAPPDATA%\pnpm`. Also listed are `go`, `.dotnet`, `%LOCALAPPDATA%\Microsoft\dotnet`, `.bun`, `.deno`, `.jdks`, `pipx`, `miniconda3`, `anaconda3`, `.nuget`, `.rustup` and `.cargo`. Cargo's `credentials` and `credentials.toml` stay denied.

**Configuration.** Maven, pip, NuGet, Gradle and git find their settings through `.m2`, `%APPDATA%\pip`, `pip`, `%APPDATA%\NuGet`, `.gradle`, `.config\git` and `.config\pip`. `%APPDATA%\Python` holds the Python user site-packages and `.pyenv` holds pyenv-win's Pythons; both are readable. The rest of `.config` is not, and the credential stores under `.config` and `.gradle` remain denied.

**The path to those directories.** The profile directory and each directory leading to a listed or excluded path, such as `AppData`, `AppData\Roaming`, `AppData\Local` and `AppData\Local\Microsoft`, can be listed and passed through. Their other files cannot be read. In the profile directory itself, exactly two files are readable: `.npmrc` and `.gitconfig`.

**Everything unlisted.** Documents, projects, `%APPDATA%\Code` and `%APPDATA%\Anthropic` are not readable through the grant, yet they are not denied. A session that needs one names it in `filesystem.allowRead` or works in it as its working directory, just as it would for a directory outside the profile.